Being approved for Enterprise Frontier Safeguards does not by itself approve a customer for a feature such as `storage` (customer-owned storage); each feature has its own entry in `programs.efs.features` on the Claude API user profile. The program-level decision is reported separately: `pending` until Anthropic decides, `active` after approval, and `rejected` after a decline or removal from the program. That decision is `programs.efs.status`, visible when the profile is retrieved, not listed, and no user-profiles beta header is sent.